The Productive connector for Claude lists project management among its capabilities. It can create and update three kinds of item in a Productive workspace: projects, tasks and subtasks. That ability extends to assignees, due dates, statuses and dependencies. Productive is an agency management platform, and the connector is listed on the Claude marketplace.